# Timeline: An Automatic Release of `claude-agent-sdk`

Two version numbers matter in the Claude Agent SDK for Python. The SDK version is recorded in `pyproject.toml` and `src/claude_agent_sdk/_version.py`. The version of the Claude Code CLI bundled in the package is recorded separately, in `src/claude_agent_sdk/_cli_version.py`. Each follows semver (`MAJOR.MINOR.PATCH`), and git tags take the form `vX.Y.Z`.

The automatic release links the two numbers: each bump of the bundled CLI version yields a new SDK patch release. It is the most common way the SDK ships, and it runs in this order.

1. **The trigger commit.** A commit that updates `_cli_version.py` is pushed to `main` with the message `chore: bump bundled CLI version to X.Y.Z`.
2. **Tests.** The `Test` workflow runs on that push.
3. **Hand-off.** When `Test` completes successfully, `auto-release.yml` fires via `workflow_run`.
4. **Verification.** `auto-release.yml` checks the message of the trigger commit and confirms that `_cli_version.py` changed.
5. **New SDK version.** It reads the current SDK version from `_version.py` and raises the patch number by one, for example `0.1.24` → `0.1.25`.
6. **Build and publish.** It calls the reusable workflow `build-and-publish.yml`. That workflow builds wheels for 5 OS targets, publishes to PyPI, updates the version files, generates a changelog entry using Claude, pushes to `main`, and creates the git tag and GitHub Release.

A typical commit log after an auto-release looks like this:

```
ccdf20a chore: bump bundled CLI version to 2.1.25
baf9bc3 chore: release v0.1.25
```

The first line names the bundled CLI version, `2.1.25`, and the second names the SDK release, `v0.1.25`.